It is the Friday before a busy season, and Henrik, who manages a lakeside boat rental, has finished setting up a phone assistant in GoHighLevel. He wants it to go live, though he isn't certain that it is fit to speak with callers yet.

MakeBox's AI Agents for GoHighLevel plugin for Claude handles this step with the `switch-agent-mode` skill. It switches a GoHighLevel AI agent on, off or to suggestion mode, after a check that the agent is ready to talk to customers. The plugin's listing adds that an agent is switched on only after the user's yes.

The skill is meant for moments when someone says things like "turn on", "activate", "launch", "go live", "publish", "pause" or "stop". Henrik's request to go live is one of them, and pausing the agent when the season ends uses the same skill.